**One declaration, three side effects**

An agent gains support for slow tools partway through a session. Its prompt cache is invalidated, its token count includes one more item, and a request with `tool_choice` of `any` may come back with a call that simply waits. All of this follows from a new entry in `tools`: the wait tool, which async tools on the Claude Messages API require. A `tool_choice` of `tool` can target it deliberately. Forcing works only where the model and the thinking setting allow forced tool use.